On Monday, a real estate agent with Claude Pro sent dozens of quick questions without trouble. On Tuesday he attached several long inspection reports to a conversation he'd kept going for weeks, and he hit his limit after far fewer messages. He wants to know the exact number he's allowed.

The Claude Pro plan's message count isn't one fixed number. How many messages a subscriber can send varies with message length, which includes the length of attached files; with the length of the current conversation; and with the model or feature being used. Tuesday combined two of those factors, long attachments and a long conversation. To understand a short session, he can look at what he attached, how long the thread had grown, and which model or feature he chose.